**"Add it to the firewall" has no obvious address**

A veterinary clinic chain's developer hears that Claude's `curl` check of a lab partner's status host was refused in the support channel. A colleague suggests a firewall change, but nobody knows which component made the decision.

In Claude Tag, such requests go through Agent Proxy, the product's network layer. Agent Proxy compares each request with domain entries, which are rules that name hosts and belong to a Claude Tag Bundle. A matching allow entry lets the request through, and a matching block entry refuses it.

The developer should therefore look at the domain entries in the Bundles attached to that channel and its workspace, starting with any block entry that names the lab's host. The Claude Tag API, which is in beta and available only to Claude Enterprise organizations, can list and change those entries.